**So Anthropic's Founder's Playbook wants founders to step away from the company once they hit launch, right?**

No. Anthropic's Founder's Playbook states that the goal "isn't to remove yourself from the company." What it asks for is operational systems that free up the founder's attention for the decisions nobody else can make. The playbook regards founder-centric operation as natural in the Idea and MVP (minimum viable product) stages, since a startup at that point needs full situational awareness and tight feedback loops. The trouble comes at the Launch stage, when a founder who keeps trying to hold every thread personally turns into a bottleneck.